# Decision guide: which agentic search run to do

The Claude Cookbook notebook dated June 25, 2026 showed a Messages API harness, written in Python, that reproduces Claude's published DeepSearchQA and BrowseComp scores by combining programmatic tool calling, server-side compaction and task budgets. It supports several kinds of run.

**To confirm that the loop works, run the demo questions.** The notebook's three demo questions finish in roughly 5–10 minutes for a few dollars of API spend. They were written in the DeepSearchQA format and are not drawn from the real benchmark.

**To reproduce a published score, load a real dataset.**

| Benchmark | Questions | Origin |
|---|---|---|
| DeepSearchQA | 900 | Kaggle Benchmarks |
| BrowseComp | 1,266 | Wei et al., 2025 (OpenAI) |

The notebook estimated a few hundred dollars and a couple of hours at moderate concurrency for a full 900-question benchmark. Whichever dataset you pick, map its schema at load time so that every row has `problem`, `answer` and `answer_type`.

**To evaluate on your own deep-research benchmark, keep the harness.** Moving it to BrowseComp or to a custom question set means swapping three things: the dataset, a few config lines and the grader.

**To compare models, change only the model under test.** The harness answers with `claude-sonnet-5-5` and grades with `claude-opus-4-6`:

```python
MODEL = "claude-sonnet-5-5"
GRADER_MODEL = "claude-opus-4-6"
```

Replace `MODEL` between runs and hold `GRADER_MODEL` fixed. Scores remain comparable across tested models because the same model grades all of them.